**Q: I'm wiring a reporting tool up to the Analytics API for our Claude for Government organization. Where do the credentials come from, and could the tool change anything with them?**

Create the key on the **Admin API keys** page of the Claude for Government organization admin portal. That page is where you create and manage the keys that your tools use with the Compliance API and the Analytics API.

These keys are read-only, so your reporting tool can read through those APIs but can't use the key to make changes. Reaching the page requires access to the organization admin portal, which means holding the Owner or Primary Owner role in the organization, or being a tenant administrator for the tenant it belongs to.